**Q: My plan was to free server resources when the MCP session ends. Without sessions, haven't we lost the cleanup signal?**

SEP-2567 (created 2026-03-11), which removes sessions from the Model Context Protocol, anticipates this garbage-collection objection and answers that sessions do not deliver the signal reliably in practice. Clients that scope a session per app launch never end it. Those that scope it per tool call end it constantly. Others end it at moments uncorrelated with the conversation, such as a page reload or a network blip. Stateless HTTP servers behind load balancers never see a connection-close at all. The proposal concludes that the session boundary is not what performs cleanup, because servers already rely on TTL-based (time-to-live) expiry to free state.